**Q: Which fonts does Anthropic's typography prompt ban, and which does it suggest?**

The example prompt `<use_interesting_fonts>`, from Anthropic's November 12, 2025 article "Improving frontend design through Skills", rules out Inter, Roboto, Open Sans, Lato and default system fonts. It then offers alternatives grouped by the look you want, from code-flavored to editorial, technical and distinctive. The relevant lines read:

```
Never use: Inter, Roboto, Open Sans, Lato, default system fonts

Here are some examples of good, impactful choices:
- Code aesthetic: JetBrains Mono, Fira Code, Space Grotesk
- Editorial: Playfair Display, Crimson Pro
- Technical: IBM Plex family, Source Sans 3
- Distinctive: Bricolage Grotesque, Newsreader
```

The prompt frames these as examples of good choices, and opens by telling Claude that typography instantly signals quality.